The maintainer of an open-source chess-coaching bot is reviewing a contributor's README edit. The bot has the Claude API remove stale engine analyses from long games, and the contributor summed up that feature's data handling in one word: "eligible." The maintainer wants the line to be accurate.

The feature is context editing, a beta capability enabled with the header `context-management-2025-06-27`, which selectively clears tool results or thinking blocks from conversation history. Its data handling status has two separate answers:

- **Zero data retention (ZDR):** eligible, with restrictions that apply to Covered Models.
- **HIPAA:** not eligible.

One word cannot cover both, because ZDR eligibility does not carry HIPAA eligibility with it. A correct README line reads: "Context editing (beta) is eligible for zero data retention, subject to restrictions for Covered Models, and is not HIPAA eligible."